An airline caterer's admin tool has a freeze switch: whenever the company's own encryption key drops out, every button that changes a Claude plugin turns gray. Kitchen managers complain that they cannot even grant a new shift team the allergen-label plugin.

The freeze is wider than it needs to be. In the Plugins API for Claude Enterprise, installation settings control who can use an organization-owned plugin, and they work normally while a customer-managed encryption key is unavailable. These endpoints can stay enabled:

```
GET    /v1/organizations/plugins/{plugin_id}/installation_settings
POST   /v1/organizations/plugins/{plugin_id}/installation_settings/{target}
DELETE /v1/organizations/plugins/{plugin_id}/installation_settings/{target}
```

The buttons worth graying out are uploads, archive downloads, and served-version changes, which return `400` with `cmek_key_disabled` or `cmek_key_network_blocked` until the key is restored.